**The QuickBooks sales-by-customer summary and parent customers**

The QuickBooks sales-by-customer summary double-counts parent customers, according to the report-builder skill in Anthropic's small-business plugin. For any customer with sub-customers or jobs underneath it, the report returns two rows carrying the same figure: a summary row for the parent and a separate "Total for" row. Both also appear in the report's own top-customer list. A naive reading ranks that customer twice and overstates every concentration figure computed from the data.